**I'm new here and have two questions about the MCP Filesystems Working Group. Who approves new members, and could the group simply vote to take on a topic outside its charter?**

Approval of a new WG Member in the Model Context Protocol (MCP) Filesystems Working Group rests with WG Member sponsors.

As for new topics, the group cannot widen its remit by its own decision. Scope expansion requires Core Maintainer approval. WG consensus covers technical design only within the existing scope. Host-side sandbox and local-disk semantics, for example, are listed as out of scope, so bringing them into the group's work would be an expansion that needs approval from the Core Maintainers.